`client.messages.count_tokens` handles a local PDF in two steps with the Anthropic Python SDK. First, open the file in binary mode and turn it into a base64 string. Second, place that string in a `document` block with media type `application/pdf`, next to a `text` block holding the instruction. The example counts for Claude Opus 5.6, and the response gives an `input_tokens` estimate. The `url` and `file` source types are not supported here.

```python
import base64

client = anthropic.Anthropic()

with open("/path/to/document.pdf", "rb") as pdf_file:
    pdf_base64 = base64.standard_b64encode(pdf_file.read()).decode("utf-8")

response = client.messages.count_tokens(
    model="claude-opus-5-6",
    messages=[
        {
            "role": "user",
            "content": [
                {
                    "type": "document",
                    "source": {
                        "type": "base64",
                        "media_type": "application/pdf",
                        "data": pdf_base64,
                    },
                },
                {"type": "text", "text": "Please summarize this document."},
            ],
        }
    ],
)

print(response.json())
```